**One step nobody else has, one step everybody else has**

Among the checklists for migrating to Claude Sonnet 5.6, moving heavy traffic gradually on the Claude API shows up exactly once. Swapping forced tool use for `auto` plus strict tools shows up on every list but one. The same starting model accounts for both oddities, so a developer who sees the gradual-traffic item and no forced-tool item is reading the steps for Claude Sonnet 5.5.